Several employees at an insurance firm have messaged the IT administrator with the same complaint: they heard they could get self-updating charts and editable animations from Claude, yet neither option is working for them. The firm is on an Enterprise plan, which explains it. Anthropic's changelog of October 8, 2026 announced Claude Dashboards and Claude Motion in beta and stated that on Enterprise both are off by default. Claude Dashboards builds dashboards that stay current as data changes, and Claude Motion creates animated explainers as code. Turning them on is a job for an admin, and the place to do it is Organization settings > Artifacts. The administrator opens Organization settings, goes to Artifacts, and turns on Claude Dashboards and Claude Motion there.